Mechanics across a bike-repair chain dictate service notes into an app, and the chain pays for the Claude usage. Since every call now carries the chain's profile ID, the developer plans to attach each mechanic's email address so that Anthropic can tell the callers apart.

The right field exists, but an email address is the wrong value. On a customer-paid Linked billing request (beta, Claude API), `metadata.user_id` tells Anthropic which person the request comes from. It takes an opaque ID, never a name, email address, or phone number. In the Python SDK:

```python
import anthropic

client = anthropic.Anthropic()

message = client.beta.messages.create(
    model="claude-opus-5-6",
    max_tokens=1024,
    messages=[{"role": "user", "content": "Tidy up these service notes"}],
    betas=["user-profiles-billing-2026-10-01"],
    user_profile_id="uprof_01HV9Z",
    billing_policy={"type": "billing_policy", "bill_to": "user_profile"},
    metadata={"user_id": "7f3a91c2"},
)
```

Here `uprof_01HV9Z` is the chain's linked profile, and `7f3a91c2` stands for one mechanic.